Two view values, `'immersive'` and `'camera'`, are given for a rendering context in the Zoom Apps SDK (`@zoom/appssdk`). An app picks one by setting `view` in the options it passes to `runRenderingContext`. Closing needs no options at all and is done with `closeRenderingContext()`. The API reference in the Zoom plugin for Claude places both methods in the Layers APIs category.

```javascript
await zoomSdk.runRenderingContext({ view: 'camera' });
await zoomSdk.closeRenderingContext();
```